# Design note: a change history for Claude Code managed-settings profiles

**Goal.** Build an internal timeline of Claude Code managed-settings profiles and their group assignments from the Claude Compliance API feed at `GET /v1/compliance/activities`.

**Keys.** Profiles are keyed by their tagged ID, which begins with `cmsp_`. User groups are keyed by tagged IDs beginning with `rbac_group_`. The prefixes let the loader check that an ID lands in the right column.

**Start of a profile.** `org_claude_code_managed_settings_profile_created` opens a profile's timeline. We store `profile_id` and `current_version`, which on this record is the initial version number. The `attestations` array is optional, so its column is nullable.

**End of a profile.** `org_claude_code_managed_settings_profile_deleted` closes the timeline. It supplies `previous_version`, the last version that was live, and `current_version`, the version number recorded by the deletion. The meaning of `current_version` therefore depends on the activity type, and the "last live version" column is filled from `previous_version`.

**No settings contents.** The creation record references what a profile contains by identifier and version. The settings document is not part of the activity record, so the timeline can show that a profile was created and at which version, but not which settings it held.

**Assignment list versions.** The list that maps groups to profiles is versioned by tags rather than by numbers. Each `org_claude_code_managed_settings_assignments_updated` record can carry `previous_list_etag`, the tag immediately before the replacement, and `current_list_etag`, the tag immediately after. We keep both as nullable strings because either may be absent or null.